**The `catch` block of `handleWebhook`**

The `catch` block in `handleWebhook`, the webhook function of the Zoom plugin's Team Chat chatbot example (anthropics/knowledge-work-plugins), logs the error and then chooses a status code by inspecting the error's text. If the message contains "signature", the response is HTTP 401 with `{ error: 'Invalid webhook signature' }`. Every other caught error produces HTTP 500 with the error's own message.

```javascript
} catch (error) {
  console.error('Webhook error:', error);

  if (error.message.includes('signature')) {
    return res.status(401).json({ error: 'Invalid webhook signature' });
  }

  return res.status(500).json({ error: error.message });
}
```